When a member of a Claude Enterprise organization doesn't see a newly granted feature right away, timing may be the reason: changes to a custom role can need up to 15 minutes, and a browser refresh may be required. The change also isn't limited to one person, since it reaches all members of the groups assigned to that role. Such changes come from opening the role under Organization settings > Roles, modifying its name, groups, capabilities, permissions, connectors or models, and confirming with "Save role."